Dimitri Masin, Neal Lathia and Danai Antoniou spotted a pattern in customer support automation while they were at Monzo. Companies were reporting automation rates of 40-50%, but they were automating only simple queries that took minimal time anyway. As Anthropic's case study on Gradient Labs tells it, this insight pointed to the real opportunity, which Gradient Labs went on to pursue: automating complex, time-consuming queries that create meaningful operational impact.